**Averaging fuel use across a month of truck data**

To answer "which vehicles burned the most fuel per kilometre in March?", a fleet dashboard serializes tens of thousands of telemetry rows into the prompt. Every row bills as input tokens, although the manager wants a list of five trucks.

On the Claude API, the better arrangement pairs the Files API with code execution. Mount the file in the code execution sandbox, let Claude compute over it there, and only the answer enters the context. The rows themselves never do.

The pattern suits large tables and artifacts from which something must be extracted or computed. Skip it otherwise: with nothing to extract or compute, the round-trip to the sandbox only adds tokens. Sandbox container time is also a cost to count, since it bills hourly beyond a free allowance.